Contextual embeddings, hybrid BM25 search and reranking each target a separate weakness of retrieval augmented generation (RAG), according to the Claude Cookbook guide "Enhancing RAG with contextual retrieval" (September 13, 2024). Contextual embeddings solve the "isolated chunk" problem, where a piece of a document lacks sufficient context. Hybrid BM25 search catches keyword-specific queries that embeddings miss. Reranking refines the final selection by applying more sophisticated relevance scoring to the retrieved candidates.